# Worked example: from open question to refined threat model

The Claude Cookbook vulnerability detection agent (April 22, 2026) is a Python Claude Agent SDK recipe that threat-models `canary.c`, a small C command-line program with planted memory-safety bugs. One unknown can be followed through both of its turns.

**The gap.** In the sample run, `claude-opus-4-7` read the program and produced a first draft from code alone. The draft remarked that source-only analysis can list the bug classes and the entry points, yet cannot say who provides `argv[1]`, the input file path, in production. Depending on the answer, the bugs are either a local hazard or a route to remote code execution.

**Where the gap is recorded.** Section 5 of the threat-model schema, Open questions, exists for such items: deployment context, real-world attacker control of inputs, and blast radius. The list sets the agenda for the interview with the application owner.

**The owner's reply.** The recipe supplies sample answers on those three topics:

```python
OWNER_ANSWERS = """\
- Deployment: `canary` is a local CLI that reads a file path from argv; it is
not network-facing.
- Attacker control: the input file is fully attacker-controlled (think email
attachment or downloaded file opened by the user).
- Blast radius: the process runs as the invoking user with no sandboxing;
memory corruption is code execution as that user.
"""
```

**What the second turn does with it.** The interview prompt inserts these answers and gives the agent these instructions:

1. Revise likelihood and impact in section 4, the Threats table.
2. Resolve every section 5 item that the answers cover.
3. Add any new threats that follow from the deployment context.
4. Keep the same schema and write the refined model to `THREAT_MODEL.md` in the target directory.